# Briefing: Sources, Warning Signs and Wording in growth-pulse

This briefing covers three parts of growth-pulse, the skill in Anthropic's Small Business plugin that assesses an owner's marketing and sales.

**Where the evidence comes from.** Pipeline data comes from HubSpot, which supplies deals by stage, new contacts, lead source, win rate, cycle time and stalled deals. Gmail or Microsoft 365 adds the volume of inbound inquiries and response times. PayPal, Stripe and Square provide the revenue trend, transaction counts and refunds, while QuickBooks gives realized revenue, the figure the books agree with. Shopify contributes orders, revenue at the SKU level and repeat purchase rate. Mailchimp offers campaign, e-commerce and audience-growth analytics, with revenue attributed to campaigns. Recent ratings and review text are collected from public reviews through web research.

**Signals the skill flags.** When a single product carries the entire trend, the skill considers growth more fragile than the headline total implies. Falling sentiment alongside steady revenue is treated as an early warning that appears in revenue two months later. A funnel stage with a steep drop-off is said to be usually worth more than any new campaign.

**How findings must be written.** Claude is told to use the exact structure in `reference/output_template.md` and to include only sections that have real data. The rules are as follows:

- Numbers lead and words follow.
- No figure appears without its comparison, because one lacking a baseline is "a missed insight."
- The campaign, product, channel or customer in question is named.
- The vocabulary is the owner's own, so "how many new leads came in and how fast" replaces "top of funnel velocity."
- A section with nothing worth reporting reads "No material change."